**Telemetry destinations became view-and-test only for API keys**

Telemetry destinations could only be viewed and tested with Claude Console API keys from December 9, 2026, and Admin API keys fell under the same restriction. Adding, changing, disabling, or deleting a destination required one of three routes: the Console, signing in to the `ant` CLI as an admin, or a service account's `org:admin` token. For the sign-in and token routes, `ANTHROPIC_API_KEY` must be left unset.